Being told that a session went idle and learning why it went idle are two steps in Claude Managed Agents (beta), and each step has its own identifier. The notification arrives for any idle reason, waiting for approval being one example. The explanation is in the session's event list. Subscribe with the webhook name, and filter events with the event name:

```text
subscribe to:      session.status_idled
filter events by:  session.status_idle
```